A furniture maker runs two jobs that sign in to the Claude API with identity-provider JWTs, one for product copy and one for assembly instructions. Both are refused with the same `401`, but the Claude Console lists a different short code beside each attempt, and the developer wants to know what they mean.

These codes are deny reasons in the authentication history for Workload Identity Federation (WIF), which checks each JWT against a federation rule. The copy job shows `match_subject_prefix`: its JWT's `sub` claim failed the rule's `subject_prefix`, a case-sensitive comparison that is exact unless the value ends in `*`. The instructions job shows `workspace_id_required`: the rule spans multiple workspaces and the request named none. For the first, compare `sub` with the prefix. For the second, supply a `wrkspc_...` ID, for example through `ANTHROPIC_WORKSPACE_ID`.